**Planning a `-replace` on our CI service account tomorrow. It has `create_before_destroy` so there's no gap. Anything in the config I should change beforehand?**

Change the account's `name` in the apply that performs the replacement. With the Anthropic Terraform provider, a forced replacement of an `anthropic_service_account` under `create_before_destroy` creates the new account first and archives the old one afterward. At creation time the old account is still unarchived, and two service accounts that aren't archived can't share a name. With an unchanged `name`, creating the new account fails.

Check `deletion_protection` as well. `anthropic_service_account` has that argument, it defaults to `true`, and a forced replacement fails at apply while it's on. Turn it off in an earlier apply.